Every 500 callbacks, a progress line appears while the Zoom plugin's Raw Audio Capture example records mixed Zoom Video SDK audio on Windows. The counter behind it goes up by one per callback. On the very first callback, the sample rate and channel count are printed and saved. `AudioCapture::OnMixedAudio` does this bookkeeping. At shutdown, the mutex is locked, the file closed and the stored values printed by the `AudioCapture` destructor:

```cpp
AudioCapture::~AudioCapture() {
    std::lock_guard<std::mutex> lock(m_mutex);
    if (m_outputFile.is_open()) {
        m_outputFile.close();
    }
    std::cout << "Captured " << m_sampleCount << " audio samples" << std::endl;
    std::cout << "Sample rate: " << m_sampleRate << " Hz" << std::endl;
    std::cout << "Channels: " << m_channels << std::endl;
}
```